**Q: New to the TypeScript Agent SDK here. My code lives in one folder and a shared library in another. How do I let Claude reach both?**

Set `cwd` to the main folder and list the other in `additionalDirectories`. The `cwd` option sets the current working directory and defaults to `process.cwd()`. The `additionalDirectories` option is a `string[]`, default `[]`, of further directories Claude can access.

```typescript
import { query } from "@anthropic-ai/claude-agent-sdk";

for await (const message of query({
  prompt: "Check how the app uses the shared library",
  options: {
    cwd: "/path/to/project",
    additionalDirectories: ["/path/to/shared-lib"],
  },
})) {
  console.log(message);
}
```

The SDK passes each entry to Claude Code as `--add-dir`. That brings more than access: with the `project` setting source, Claude Code also loads the added directory's skills, commands and subagents.